`ConnectedDatabase` is a field of three Amazon Redshift Data API catalog actions: `ListSchemas`, `ListTables` and `DescribeTable`. The redshift-api skill reference in Anthropic's claude-tag-plugins repository says it lets a caller browse a different database than the one it connects through, which the reference associates with cross-database queries. The pattern fields used by the catalog actions, `SchemaPattern` and `TablePattern`, follow SQL `LIKE` wildcards, namely `%` and `_`.